**Q: My batch for Claude Sonnet 5.6 was created without complaint, but the long-output requests all came back `errored`. I sent the extended output header, so shouldn't a bigger `max_tokens` be fine?**

Not on this model. The `output-300k-2026-03-24` beta header has no effect on the output limit of Claude Sonnet 5.6. Each batch request has to set `max_tokens` to 128,000 or lower.

Successful batch creation doesn't show that the values are valid. The Claude API creates the batch anyway, and then every request above the limit ends with an `errored` result. Lower `max_tokens`, and divide longer output among several requests. Check for this if you're migrating from Claude Sonnet 5.5, Claude Sonnet 5, Claude Sonnet 4.6 or Claude Haiku 5.5.